Swagger Contract Testing is a plugin in the Claude marketplace, listed at claude.com/marketplace/plugins/swagger-contract-testing. Its listing describes it as an expert assistant for PactFlow and Pact contract testing. The topics it covers are consumer-driven contracts, provider verification, can-i-deploy, Bi-Directional Contract Testing (BDCT), the Drift CLI (command-line interface) and OpenAPI spec parsing. The plugin also comes with specialized agents for reviewing pact tests and for generating them.